A genealogy app's record-merging agent was cut off in the middle of a script that combines duplicate family trees. Running that script a second time on the same files would tangle the trees further.

On a self-hosted Claude Managed Agents server, that second run is possible. After the agent is unpaused and the session gets its next message, a call that the pause interrupted can run again, in a sandbox that has the same `/workspace` with whatever the first attempt left there.

Archiving the session prevents the repeat, at a price. It can't be undone, and the session can lose `/workspace` at the stack's next check, which can come at once. If the half-merged files matter, the developer follows all the steps to stop the sandbox and copies the files before archiving. During an administrator's pause, the built-in roles let only an administrator archive the session.